`{"type": "auto", "evaluated_permission": {"type": "allow"}}` is the `evaluation` value that Claude Managed Agents puts on a tool-use event when the tool's permission policy is `auto` and the server determined the call safe. The event's top-level `evaluated_permission` is `"allow"`, and the call ran. No `reason_code` appears in this form, since that code accompanies `ask` and `deny` outcomes. An `agent.custom_tool_use` event is the exception to "ran": there, `"allow"` hands the call to your application to run.